No root user, no Linux capabilities, no privilege escalation and no mounted service account token: that is how the example Kubernetes pod for Claude Code's self-hosted Agent Proxy is hardened. The proxy is the component that self-hosted runners register through. At pod level, the Deployment sets `runAsNonRoot: true`, gives `runAsUser`, `runAsGroup` and `fsGroup` the value 10001, selects the seccomp profile type `RuntimeDefault`, and sets `automountServiceAccountToken: false` and `enableServiceLinks: false`. At container level, it sets `allowPrivilegeEscalation: false` and `capabilities: drop: [ALL]`. The ID 10001 matches the `agent-proxy` user that the example image creates.